Your inspection choice for a Claude Enterprise MCP tunnel sets which tunnel tokens a TLS-intercepting forward proxy can read. The options are to exempt the tunnel client or to inspect all connections. The choice also limits which images, `tunnel-gateway` or `tunnel-client`, should get the forward proxy's certificate authority (CA). An image's trust in that CA lets the proxy read tokens, so leave the CA out of any image that the choice doesn't require.